**Q: Where does a per-turn nudge go in a Claude API tool loop if I'm not sending the `clear_at` beta header? And do I clean up the old ones?**

Place it as a text block in the user message, after the `tool_result` blocks that return your tool outputs. On the next turn, add a fresh text block in the same position of the new user message.

Don't clean up. The earlier copies stay in the transcript, because prompt caching is a prefix match: removing an old nudge alters bytes that were already cached, and everything after that spot is invalidated.

The alternative is a turn-scoped system message with `clear_at: "next_user_message"`, which requires the beta header `mid-conversation-system-clear-at-2026-08-21`. The text-block approach is the cache-preserving option when that beta is off.